Which adverse events would cause the study intervention to be stopped, or a participant to be discontinued or withdrawn? A protocol should answer that question explicitly, given that a participant can leave by voluntary withdrawal or be discontinued by the principal investigator (PI). This instruction comes from Section 7, on intervention discontinuation and participant withdrawal, of the NIH/FDA protocol template included with the clinical-trial-protocol skill in Anthropic's anthropics/healthcare repository.